`message._request_id` looks private because of its leading underscore, but the Anthropic Python SDK makes it public, and application code can read it. The property holds the value of the `request-id` response header. Its status does not extend to similarly named things: other properties, methods and modules whose names begin with `_` are private unless they are documented otherwise.

```python
from anthropic import Anthropic

client = Anthropic()

message = client.messages.create(
    max_tokens=1024,
    messages=[{"role": "user", "content": "Hello, Claude"}],
    model="claude-opus-5-6",
)
print(message._request_id)  # public despite the underscore
```